A developer at an insurance firm draws boxes on large scanned forms using pixel positions from claude-sonnet-5. The boxes miss their fields, and she has been correcting them with a hand-tuned multiplier.

Claude's pixel coordinates are positions in the image Claude saw, after any automatic downscaling. Scans beyond the model's limits (2576 pixels per side and 4784 visual tokens for claude-sonnet-5, at one token per 28×28-pixel patch) get shrunk first. The fix is to resize before uploading, so the image she holds is exactly what Claude sees and every coordinate maps 1:1.

The Claude Cookbook does this in Python with Pillow and `resized_size()`, the reference function from Anthropic's vision coordinates guide that computes Claude's target size:

```python
from PIL import Image as PILImage

def prepare_image(image: PILImage.Image) -> PILImage.Image:
    target = resized_size(image.width, image.height)
    if (image.width, image.height) == target:
        return image
    return image.resize(target, PILImage.Resampling.LANCZOS)
```

She uploads the result and draws on it.